**I wanted a whole quarter of per-user token usage in one request, ending at 23:59:59 on the last day. Will that work with `user_usage_report`?**

A quarter is too long. On the legacy Claude Enterprise endpoint `GET /v1/organizations/analytics/user_usage_report`, the range may span at most 31 days, so split the quarter into several requests.

You also don't need 23:59:59. The optional `ending_at` parameter is exclusive, so you can pass midnight of the following day. A `starting_at` or `ending_at` in the last second of a minute, such as 23:59:59, counts as the start of the next minute anyway. If you omit `ending_at`, it defaults to the earlier of now and `starting_at` + 31 days.

```
GET /v1/organizations/analytics/user_usage_report?starting_at=2026-01-01T00:00:00Z&ending_at=2026-02-01T00:00:00Z
```